**Q: My understanding is that if an AI agent's sessions aren't walled off from each other, one bad conversation can contaminate later ones. Is that right?**

Yes. Anthropic's Zero Trust for AI Agents guide calls the control memory isolation, meaning strict boundaries enforced between sessions and between users. It names two risks when those boundaries are missing. Poisoned context from one conversation can influence future interactions, which is the case you describe. Exposure also runs backward, because a compromised session can access data from previous sessions. According to the guide, session isolation ensures that information from one conversation cannot affect another, and this limits how long any successful poisoning attempt persists.